**Async tools: treat all tool output as untrusted**

Async tools on the Claude Messages API produce a first result (the `tool_result` block sent right away, such as one with `status: "running"`) and late results (blocks sent afterward for the same call). All tool output should be treated as untrusted: first results, late results, and the output of every other tool while a call is running. The output belongs inside `tool_result` blocks rather than `system` prompts or plain user `text` blocks. These practices lower the prompt injection risk without removing it.